**Why `demo-1` is not the ID reported in the agent's events**

Someone who posts to `/sessions/demo-1/messages` on the "Hosting your agent" cookbook's hybrid server gets back events that name a UUID instead of `demo-1`. Two identifiers are involved. The path ID belongs to the caller, while the Python Claude Agent SDK creates its own, which the server learns from the first turn's `ResultMessage` and stores in a map under `/data`. Follow-ups and container restarts leave the UUID unchanged. It is the value shown as `session_id` in the `init` and result messages.